Matching every Square payout to the bank and recording the processing fees on it is part of keeping the books for a client that sells through Square. An accounting firm can request this work from Claude, with the client's books held in QuickBooks Online or Xero. The marketplace listing describes the task as "Book payouts and fees", and the plugin that performs it is NumbersGame MCP Square, also called Numbers Game – Square.